**My `delete_rows` tool should only ever run inside a script Claude writes, never as a one-off call. Can I count on the code-only caller setting to enforce that?**

You can't. In Claude API programmatic tool calling (code execution tool `code_execution_20260120` or later), `"allowed_callers": ["code_execution_20260120"]` guides Claude to call the tool only from within code execution. Supported models such as `claude-opus-5-6` are strongly guided to respect it, but the API doesn't hard-block a direct call, and the field is not a security boundary.

Your client must therefore be ready for a direct `tool_use` block for any tool it defines, `delete_rows` included. Such a block is recognizable by its `caller` field:

```json
"caller": { "type": "direct" }
```

If a direct call to that tool is unacceptable, make that decision in your own handler.